The developer of a travel kiosk has two C# helpers ready, one for weather and one for sums, each defined as a `BetaRunnableTool` (a tool definition plus the code that runs it). What remains is a conversation in which Claude uses them without hand-written code shuttling results back and forth.

The beta tool runner in the Claude C# SDK manages that request/response cycle. Call `client.Beta.Messages.ToolRunner` with two arguments: first a `MessageCreateParams` from `Anthropic.Models.Beta.Messages`, then the list of runnable tools, which stays outside the params object.

```csharp
var client = new AnthropicClient();

var runner = client.Beta.Messages.ToolRunner(
    new MessageCreateParams
    {
        Model = Model.ClaudeOpus5_6,
        MaxTokens = 1024,
        Messages =
        [
            new BetaUserMessageParam
            {
                Content = "What's the weather like in Paris? Also, what's 15 + 27?",
            },
        ],
    },
    [getWeatherTool, calculateSumTool]
);

await foreach (var message in runner)
{
    Console.WriteLine(message);
}
```

`await foreach` walks through the messages that the runner yields.